A new engineer on a freight-tracking chatbot spends a week testing whether to batch its Claude API calls, then learns that a predecessor had already rejected the idea because customers wait on each reply. Nobody had written it down.

The cost profile and plan produced by the `/claude-api cost-optimize` workflow is built to prevent this repeat. It contains:

- the starting assumptions: scope, quality bar and baseline
- the token profile, showing where the tokens go
- the chosen levers (cost-reducing techniques such as prompt caching), each with the measured expectation it carries
- the levers deliberately skipped and the reason for each, including any dropped for platform availability

For this chatbot, the skipped list would record that the Batch API was set aside because a user is waiting on the response, so the next person has no need to reargue it.